**`slack_channel_id` and `slack_workspace_id` have two meanings**

`slack_channel_id` and `slack_workspace_id` mean different things depending on where they appear in the Claude Tag API (beta, for Claude Enterprise organizations).

* As a query parameter, each takes Slack's own ID.
* In a request body or a response, each holds the `id` issued by the Claude Tag API.

Bodies and responses can contain Slack's own IDs as well, and those always sit under `slack`, as `slack.channel_id` and `slack.workspace_id`.